**We're onboarding a new organization into our Compliance API Security posture check tomorrow. Will reviewers get a pile of tickets in 15 days for attestations our SIEM never saw?**

Not for the ones that day one turns up. Your first run for an organization, identified by the `evaluated_at` of its first 200, has its own rule for two mismatches:

- Row 10: the response has an attestation, while you have no stored activity or only ones older than `attested_at`.
- Row 11: `status` is `failed`, `current_value` is `null`, and you have no stored attestation as `control_failed`.

On that first run, store the placeholder (the record standing in for the missing activity) immediately, skip the 15-day wait, and send nothing for review. The wait and the flag apply to mismatches found on later runs.